**Q: Why merge Chat and Cowork at all? What does Anthropic say we gain?**

Anthropic lays out its position in the webinar "Unified Claude: What it means for admins," where unified Claude means Chat and Cowork combined into one experience. The company names benefits for three groups. For teams, it says one unified Claude is simpler. For end users, it says the unified experience makes it easier to use Claude for work. For admins, it says a single Claude is easier to govern. These are Anthropic's own claims about the change, and the webinar sets out to explain the reasoning behind them to admins and security teams.